# How to read Chat and Cowork unified activity from List User Activity

Chat and Cowork unified puts Cowork's features inside claude.ai chat. Activity recorded while a member had it turned on is reported in its own object by List User Activity (`GET /v1/organizations/analytics/users`), which Claude Enterprise organizations call with an API key that has the `read:analytics` scope.

1. **Check that the object is present.** `chat_cowork_unified_metrics` is optional and nullable. Where Chat and Cowork unified is not available, the response omits the field.

2. **Pick the half you need.** The object splits into `chat` for chat activity and `sessions` for Cowork activity.

3. **Reuse the `chat_metrics` definitions where they match.** Under `chat`, the fields `connectors_used_count`, `distinct_artifacts_created_count` and `distinct_connectors_used_count` measure the same things as the fields of the same name in `chat_metrics`. The difference is scope: they cover activity recorded while the feature was on.

4. **Read the conversation count with its exception.** `chat.distinct_conversation_count` is the number of distinct chat conversations the member took part in while the feature was on. On a day when all of a chat's messages count in `sessions.message_count`, that chat can be left out. A member may therefore show fewer conversations than expected, and `sessions.message_count` is the field to inspect next.

5. **Mind precision over several days.** In date-range mode, where the request spans days instead of naming one `date`, `distinct_conversation_count` and `distinct_connectors_used_count` are approximate, typically within 2%. `distinct_artifacts_created_count` stays exact, because a creation belongs to a single day and the daily counts add up without overlap.

6. **Allow for nulls on rollups.** The conversation count and the distinct connector count are both null on aggregated rows where a distinct count cannot be computed.